**Margin comments on a draft procedure for Safety Case responses**

The draft below describes how a team responds to Safety Cases, Anthropic's requests to investigate messages under Enterprise Frontier Safeguards (beta), by writing response files to an Amazon S3 Case bucket.

> "Name the response file after our internal ticket number."

Change this. The file belongs at `review-responses/<case_id>.json` (in Google Cloud Storage, `<organization ID>/review-responses/<case_id>.json`). The name must match the `case_id` field, and both use the Safety Case's `rvc_` ID. Add that the file must be plain JSON, no larger than 256 kB, without a byte order mark.

> "Any tool is fine for saving the JSON."

Windows PowerShell 5.1 is a known exception. The byte order mark that it adds invalidates the file, Anthropic counts that as no response, and the Safety Case can remain `open`. Tell reviewers to replace such a file with a valid one while the Safety Case is open.

> "Page the on-call engineer if `status.type` is `open` after one hour."

An hour is too short. Anthropic reads `review-responses/` on a schedule, so `open` during the first day is normal. Set the threshold at a day.

> "`closed` means Anthropic received our response."

Incomplete. After `closed`, read `status.reason`. Receipt is confirmed by `status.reason.type` equal to `responded`. A `null` `status.reason` confirms nothing, although it can appear when Anthropic does have the response.

> "To correct a determination, upload a new file after the close."

Remove this line. A closed Safety Case doesn't reopen, and Anthropic ignores a file written afterward. The first valid response that Anthropic reads is the one that counts.